The developer of a restaurant reservation agent prefers strict validation: no guessing about what a tool call meant. So when Claude Sonnet 5.5 sends `guest_count` to a booking tool whose parameter is `guests_count`, the code throws and the diner's chat ends.

Validation can stay strict without ending the chat. Claude Sonnet 5.5 occasionally passes a known parameter under a slightly different name, or gets a tool name's letter case wrong. The harness, meaning the code that runs the tools, can answer such a call with a `tool_result` that has `is_error: true` and states the exact expected name. The message might read:

```text
Unknown parameter "guest_count". The expected name is "guests_count".
```

The model usually corrects the call on its next turn. For letter-case slips, a harness may instead simply accept the call when the match is unambiguous.